Most runs of an escape-room company's puzzle-design agent finish quickly with a tidy set of clues. Last Thursday's run took far longer and returned a single riddle. The owner asks the developer two things: what was it doing all that time, and how much did that one run consume? Her own logs hold only the request and the final answer.

The session viewer for Claude Managed Agents answers the first question. It is part of the Claude Console and lets you see what an agent did in a session. Per-session usage totals answer the second by showing what the session used.

She opens Thursday's session in the Claude Console, reviews the agent's activity, and sets its usage totals beside those of an ordinary session to show the owner how far the two differ.